**Where does the Small Business plugin keep track of how I write?**

In Anthropic's knowledge-work-plugins repository on GitHub, the Small Business plugin has a shared file at `small-business/shared/voice-profile.md`. That file holds the business owner's writing voice. The voice is learned one time, from real samples of the owner's writing, and then every skill in the plugin that writes something in the owner's name reuses it. A skill here is one of the plugin's task-specific workflows, such as drafting an invoice reminder or an email reply. Because the profile lives in one shared place, those skills all draw on the same description of how the owner writes.